Sam built a bookkeeping agent alone and is comfortable in a terminal. Now two teammates want to see what it does, and he wonders whether he needs to build a dashboard first.

Question 8 of the founder interview in Anthropic's launch-your-agent skill asks who uses the agent and where. For a solo founder, the launch scripts plus `ant` or curl are the interface, and nothing more needs building.

A founder with a small team that wants visibility uses the Console, with its session list and session viewer, plus the agent-overview page that the skill generates. That covers Sam's teammates for v0, the first launched version on Claude Managed Agents.

Where it suits the need, the skill also offers a generated interface, which Claude Code builds in a follow-up session: graphical output, a results viewer over the Files/Sessions API, or a way to interact with the agent. That is v1 work.